Which release is running? That question stalls a night-shift engineer at a ski resort's lift-pass system, who has been opening container specs one by one to guess what version of the Claude connection a colleague installed on Kubernetes. For MCP tunnels in Claude Enterprise, the answer is one command when the install was made with `helm`:

```bash
helm list -n mcp-tunnel
```

The output shows the chart version, and releases of the tunnel stack are listed under exactly that number. If the command reports `3.0.0`, the install is release 3.0.0, which came out on December 15, 2026. Anthropic supports Helm chart 3.0.0 and later. The command applies to installs made with `helm`. A Docker Compose deployment is identified differently, by the image digests in its deployment directory's `.env` file.